The advisor tool's `model` is the subject of the Claude Messages API 400 error `cannot be used as an advisor in a request that uses async tools`. That model lacks support for async tools, which the request uses. There are two fixes: name an advisor model that does support them, or remove the advisor tool from `tools`. With thinking blocks in `messages`, either edit can fail the prefix check. Removal carries additional conditions, so review how the advisor tool works in multi-turn conversations before taking it out.